**Letting a Claude Agent SDK agent use tools without prompting**

For an agent to work on its own, its tool calls need to be approved ahead of time so that no prompt interrupts them. The Claude Agent SDK does this by auto-approving every tool named in a list option. TypeScript calls the option `allowedTools`, and Python calls it `allowed_tools`.

```typescript
import { query } from "@anthropic-ai/claude-agent-sdk";

for await (const message of query({
  prompt: "Find and fix the bug causing test failures in the auth module",
  options: {
    allowedTools: ["Read", "Edit", "Bash", "Glob", "Grep"]
  }
})) {
  if (message.type === "result") {
    console.log(message.subtype);
  }
}
```